**My Claude Code mod logs every `tool.call`, but calls that our company's managed hook blocks never show up in the log. Bug?**

That's expected. A mod's `tool.call` hook is an event handler that runs when Claude is about to use a tool, but it isn't the very first thing to run. `PreToolUse` hooks defined in managed settings run ahead of the first mod's `tool.call` hook. If one of those managed hooks blocks the call, Claude Code runs no mod's `tool.call` hook for it.

This placement applies only to `PreToolUse` hooks from managed settings. Those from other settings files run at a later point, after the last mod has called `next`.